Members of a cycling club post long ride reports to a PHP forum hosted on AWS, and the site's developer wants Claude to produce short digests. He prefers explicit settings on his laptop and environment variables on the server, and hopes one client can handle both.

The PHP client for Claude Platform on AWS can. That service is Anthropic-operated access to Claude with SigV4 authentication, AWS IAM access control and AWS Marketplace billing. Composer installs the Anthropic SDK together with the AWS one:

```bash
composer require anthropic-ai/sdk aws/aws-sdk-php
```

Locally, he passes named arguments:

```php
$client = new Anthropic\Aws\Client(awsRegion: '...', workspaceId: '...');
```

On the server, where `AWS_REGION` and `ANTHROPIC_AWS_WORKSPACE_ID` are set, the constructor takes none:

```php
$client = new Anthropic\Aws\Client();
```

Both values are required in either case and have no default. Models are named with bare IDs such as `claude-sonnet-5-6`.